A game developer had Claude Code try an experimental physics tweak in the background. It was a dead end, and he wants the whole attempt thrown away without pushing junk to the team's remote.

`claude rm` refuses at first because the background session's worktree has unpushed commits. From Claude Code v2.1.260, the message can offer a discard route. Before taking it, he must be sure that he needs neither the worktree, nor the commits, nor any uncommitted changes. He then follows the step the message gives: pressing `Ctrl+X` twice on the session's row in agent view, or running the command that `claude rm` printed, which has this form:

```bash
claude rm <id> --discard-unpushed <commit>@<worktree-id>
```

This route applies only when the message offers it. If Claude Code refuses a second time, he follows the new message.